A university department keeps dozens of Slack channels, one for each course and lab group. Priya, the department coordinator, wants the same Claude Tag Bundle usable in all of them and dreads connecting each channel by hand.

She can attach the Bundle once, to the Slack workspace. A Claude Tag Bundle attached to a workspace can be used in that workspace and in every channel in it, so separate channel attachments are not needed for that reach. The call is Attach Bundle, from the Claude platform's beta organization API:

```
POST /v1/organizations/claude_tag/bundles/{bundle_id}/targets
```

This endpoint accepts either a Slack channel or a Slack workspace, and Priya chooses the workspace. The workspace must already be set up before she attaches to it.